Floor plans at a real-estate listings company get exported by hand: someone opens a desktop drawing program, clicks through its menus and saves each file. A developer hopes that letting Claude issue shell commands will also let it launch that program and work the menus.

The Claude bash tool won't do that part. Its session is command-line only, and GUI applications are not supported. Claude requests a command in a `tool_use` block, the company's application runs it in a bash session, and the output comes back in a `tool_result` block.

The tool fits the surrounding command-line work: running scripts, managing files and processing data. If the export can be written as a script that needs no window and never waits for input on stdin, Claude can request it. Archiving the results works too, for example with `tar -czf backup.tar.gz ./data`.